The name, logo, and homepage of a live Sign in with Claude app (beta) are reviewed settings: a new value saves immediately in the Claude Console and returns the app to review. Adding a redirect URI does the same, except where the domain rules exempt it. Sign-in usually keeps working while that review runs, with one visible difference: the homepage's hostname is displayed where the app's name and logo would be. Organizations that Anthropic invoices need no review for changes.